No API keys are kept in Claude when it connects to the Faraday customer context platform, the marketplace listing says. Access is granted through a browser window instead: the first time the integration is used, Claude opens it so that the user can sign in to Faraday and authorize access. This OAuth 2.0 flow is the authentication method of the Faraday connector for Claude.